A real estate site writes thousands of short listing blurbs each night. To save tokens, its Python job told Claude Opus 5 to skip reasoning:

```python
client.messages.create(
    model="claude-opus-5",
    max_tokens=16000,
    thinking={"type": "disabled"},
    messages=[{"role": "user", "content": "..."}],
)
```

The developer now wants the job on Claude Opus 5.6 and still wants it lean. Swapping only the model ID won't work, because Claude Opus 5.6 returns a 400 error for `thinking: {"type": "disabled"}`. Thinking is always on for this model, and the control is the effort level, which sets how much the model thinks.

The migration has two steps. First, omit `thinking` or change its type to `"adaptive"`. Second, choose a lower effort level in `output_config`:

```python
client.messages.create(
    model="claude-opus-5-6",
    max_tokens=16000,
    output_config={"effort": "low"},
    messages=[{"role": "user", "content": "..."}],
)
```

Here `low` sits below the Claude Opus 5.6 default of `medium`.